**Porting an MCP setup that uses a URL and a credential vault**

An MCP configuration made of a server URL plus a credential vault can't move unchanged to Claude Managed Agents on Amazon Bedrock, which is in beta. Credential vaults aren't offered there, and MCP servers aren't named by URL. The server is identified by an ARN (Amazon Resource Name), and it keeps its tools' credentials itself. It also decides what the tools are called, so check any code that expects particular tool names. The resource that plays this role is an AgentCore Gateway.